Cache misses keep appearing in a video-processing agent where Claude issues terminal commands to convert and rename clips. The developer suspects the command-line capability and considers moving it into a separate, uncached request.

Splitting it out isn't needed. The Claude API's bash tool has no special prompt caching interaction, because it behaves as a standard client tool. Its definition is cached like any other when `cache_control: {"type": "ephemeral"}` sits on the last entry of the `tools` array.

The misses are better traced through the usual causes. The cached prefix runs `tools` → `system` → `messages`, and a change invalidates its level and all later ones. Editing any tool definition invalidates everything. Changing `tool_choice` or `disable_parallel_tool_use` invalidates the messages cache, and so does toggling images between present and absent, which matters if the agent only occasionally sends Claude a video frame.